An independent grain analyst named Boris has two jobs in mind. One is a market brief he requests whenever a client calls, and the other is a roundup that should arrive every Monday at 7 without him lifting a finger.

Q5, "Cadence", in the founder interview of Anthropic's launch-your-agent skill maps these to different Claude Managed Agents features. "When I ask" maps to plain sessions: create one, then send the kickoff that starts the work. The guide calls this fine for a first version and for testing.

Recurring answers such as "nightly", "weekly" or "Every Monday at 7" map to a scheduled deployment. It takes a cron `expression`, an IANA `timezone`, and `initial_events` carrying the kickoff. Boris doesn't have to wait for Monday to see whether it works, because the guide advises testing instantly with the manual `run` endpoint before trusting the cron.